A platform team maintains an internal authentication library that nearly every engineer in the company depends on. New people keep asking to see its security results, and the team's administrator is tired of adding names one at a time. Claude Security, the beta code-scanning feature in Claude.ai for Claude Enterprise accounts, offers a second way to share. Besides clicking Share in a Project to give specific members the Full, Triage, or View role, she can share the Project with her whole organization. A Project is the unit that holds the scanned repositories and controls access to them. Sharing org-wide suits this library, while Projects that belong to one service or team can stay shared with named members.